**`unrestricted` networking is the exception**

`unrestricted` is a networking choice for a Claude Managed Agents environment, reserved for one condition: the agent must reach hosts that can't be listed in advance. In every other case `limited` is preferred, allowing only what the job needs. Whichever of the two is chosen, it should be written into the environment config explicitly, so that the setup does not depend on the API default.